Most of the morning is gone before a junior rep at a software reseller speaks to anyone, and her customer records are never current. She wonders whether another seller has got out of the same pattern. Shahboz Ibragimov, a business development representative on Anthropic's Japan team, wrote in October 2026 that his own workflows had been mostly manual until earlier that year. He spent a couple of hours each morning routing and qualifying leads, then wrote emails in Japanese or English. Updates to the CRM, the customer records system, came in whatever time was left, and he was often a day or more behind.

By the time of his article, his agents on Claude Managed Agents prepared most of that work before his day started, and he reviewed it. He got there gradually: he handed Claude one piece of work at a time, corrected what it got wrong, and saved the corrections.